Marta leads a small engineering team and starts every weekday scrolling through chat channels and open code reviews to find out what moved overnight. She wants one short summary waiting for her instead.

The Managed Agents: Daily Brief quickstart, in Anthropic's claude-quickstarts repository on GitHub, does that job. It is a scheduled agent built on Claude Managed Agents. Each weekday it reads your Slack channels and GitHub pull requests, then posts one short brief to Slack.

Its deployment is defined entirely as files, which are applied with `ant apply`. Those files cover the agent, the environment, two memory stores, a vault and a cron deployment, the piece that supplies the schedule. Marta can therefore read the whole setup in the project's files before she applies it.